**Keeping a failed query out of the next request to Claude**

A query that ends in an error has already been added to the stored conversation, so it would travel with the user's next message unless something removed it. The TypeScript MCP (Model Context Protocol) tutorial client, docs version 2026-07-28, removes it in the chat loop's `catch` block, which runs when `processQuery` throws. There the message array is shortened to the size it had before the query:

```typescript
this.messages.length = historyLength;
```

That earlier size was recorded ahead of the call with `const historyLength = this.messages.length;`.